**Q: Is there any Claude model where I can seed the first words of the answer and still have it reason first?**

No. Seeding the answer is called prefill: the request ends with an `assistant` message. It never runs together with thinking in the Claude API, and the outcome depends on the model.

Claude 4.6 and later models and Claude Mythos Preview reject prefill. Other models, such as Claude Opus 4.5 and Claude Haiku 4.5, accept the request, but the API serves it with thinking off. That second case is easy to overlook, since you get a response, just one produced without thinking. To keep thinking, remove the final `assistant` message.